Each matter in the claude-for-legal regulatory-legal plugin keeps a running record of events that is only ever added to, newest entry first. The record starts with a dated entry:

```markdown
## [YYYY-MM-DD] — Matter opened

Intake completed. Slug: `[slug]`. Status: active.
```

That entry can also hold early context worth keeping that goes beyond the matter's `matter.md`, such as "Opened in response to inbound MSA draft from [counterparty]." The matter-workspace skill seeds this log as the file `history.md`.